`workflows` and `subagents.inline_agents` are two settings in the `multiagent` block of a Claude Managed Agents (beta) agent. The first lets the agent start workflow runs, which run many agents in the background, and the second lets it define subagents itself. In an update that moves the agent from `coordinator` to `multiagent_20261001`, both default to enabled when omitted. Either one stays off if that same update sets it to `{"type": "disabled"}`.